**Upload limits: 1,000 files, 2 GB, 480 MB**

One upload to a Claude Code project, made at claude.ai/code or in the desktop app, is capped at 1,000 files and 2 GB, and no individual file may exceed 480 MB. These limits cover material you give the project's threads to read. At creation, that material goes in the **Context** field of the **New project** dialog. For an existing project, use its **Context** tab. Pro, Max, Ultra, Team, and Enterprise plans have Projects in public beta.